**Getting more, or less, reasoning from a model that decides for itself**

Some Claude models, such as Claude Sonnet 5.5 by default, judge on their own when reasoning is needed and how long it should run; this mode is called adaptive thinking. A developer can still shift that judgment. Pushed upward, Claude thinks more readily and at greater length. Pushed downward, it can answer a simpler problem with no thinking whatsoever. The control that does the pushing is the effort level, set in the Claude Messages API through `output_config.effort`.